What happens if Claude calls `navigate` after you've switched it off? The call stops at the SDK, which refuses it ahead of your driver's code. This is how the beta browser toolset in the Anthropic Python and TypeScript SDKs treats every disabled member, meaning a browser operation whose `enabled` setting is false, for instance through the driver's `configs` option.